A developer who left a consulting firm for a fitness-app startup remembers how the firm pulled Claude spending for its claude.ai deployment, and plans to use the same endpoints again. The startup, though, has a Claude Console organization.

The firm was calling the cost and usage endpoints of the Claude Enterprise Analytics API. These endpoints are legacy, they take an Analytics API key, and they are available to Claude Enterprise (claude.ai) organizations. Claude Console organizations can't use them, so the plan won't carry over.

The startup has two APIs open to it, each called with an Admin API key (`sk-ant-admin01-...`) or another Admin API credential. One is the legacy Usage and Cost API. The other, recommended for new integrations, is the Usage and Cost Analytics API (beta), which Claude Enterprise organizations can also call with an Analytics API key.